**Several sessions share one filesystem in our self-hosted Claude Managed Agents setup. The worker always wipes `/mnt/memory/`, so we're covered, aren't we?**

Not always. The worker deletes its working copy of a memory store when it finishes with a session, but a worker that exits without running its teardown leaves the copy behind under `/mnt/memory/`.

In Managed Agents (beta), three things about that path are your responsibility when you self-host:

- cleaning up leftover copies
- setting the permissions on `/mnt/memory/`
- isolating sessions that share a filesystem

The third item applies directly to your design, so plan for the isolation as well as for the cleanup. The store itself and its version history are hosted by Anthropic; the leftover files are only the local copy.